**Model support for `between_tools`**

The thinking type `between_tools`, which turns off up-front thinking, is accepted by Claude Sonnet 5.5 alone. When `thinking: {"type": "between_tools"}` goes to any other model, the Claude API returns a 400 `invalid_request_error` whose message begins:

```text
"thinking.type.between_tools" is not supported for this model.
```

Two fixes are available. Leave the `thinking` field out (`Thinking` in the C# and Go SDKs), or set it to a value that the chosen model accepts.